**Q: Every status line example I've found for Claude Code is a `.sh` file. I'm on Windows, so am I out of luck?**

Windows is supported too. The Claude Code status line, the bar at the bottom of the interface that displays a script's output, can be configured on Windows with PowerShell or Git Bash.

The `.sh` examples are Bash scripts, which work on macOS and Linux. A typical one is saved as `~/.claude/statusline.sh` and made executable with `chmod +x`. On Windows, look for the PowerShell or Git Bash version of the setup instead. The way a status line works doesn't change: Claude Code passes JSON session data to your command on stdin and displays what it prints.